Priyanka is building a new way to carry Model Context Protocol messages between processes. She has questions about how messages are delimited, how a request gets cancelled, and how older clients keep working, and she is unsure which MCP group wants to hear them.

All of these belong to the MCP Transports Working Group under its transport bindings scope. That scope lists framing, delivery, request and envelope metadata, cancellation and termination, connection lifecycle, backward compatibility, and the behavior of existing and future MCP transports. A mechanism that does not exist yet, like Priyanka's, therefore counts.

To decide whether a given question concerns the binding or the core protocol, she should check the transport overview in the current MCP specification. That overview defines the boundary between a transport binding and core protocol semantics.